**I assumed `claude plugin eval` only worked on a plugin I'm developing locally. Can I test one I installed?**

It handles installed plugins too. Pass the plugin's name as the target, either bare as `name` or qualified as `name@marketplace`. A skills-directory plugin uses `name@skills-dir` and behaves the same way.

```bash
claude plugin eval my-plugin
claude plugin eval my-plugin@skills-dir
```

Claude Code reads the plugin and the cases in its eval directory either in place or from the installed copy. The results go under the directory you ran the command from: `./evals/results/` by default, or `./<dir>/results/` if you pass `--eval-dir`.